The winter menu server at a catering company was supposed to be disconnected last week, yet its address is still configured, and the upgrade reported no error. The developer had run `helm upgrade` with `--reuse-values` on the Anthropic Helm chart for the company's MCP tunnel on Claude Platform (research preview).

That flag is the likely cause. Helm deep-merges values, and the merge can silently leave in place a route that was deleted. Routes are the entries under `gateway.config.routes` that map a name to an upstream MCP server. The fix is to maintain one complete `values.yaml` listing exactly the wanted routes and to pass it with `-f values.yaml`, leaving `--reuse-values` off:

```bash
helm upgrade mcp-tunnel \
  oci://us-docker.pkg.dev/anthropic-public-registry/charts/mcp-tunnel \
  --version 2.1.0 \
  -n mcp-tunnel \
  -f values.yaml
```